A value such as `rbac_group_012rppKaSVsmTo6NqRDXQXNF`, which begins with `rbac_group_`, is the RBAC Group ID in the Claude API reference example for adding a group member. A value such as `user_01WxYzAbCdEfGhJkMnPqRsTu`, which begins with `user_`, is the User ID in that same example. The first fills `rbac_group_id` and the second fills `user_id` for Add RBAC Group Member, the beta endpoint reserved for Claude Enterprise organizations.